**What an agent can read when you run a worker locally**

Anything readable by your user account is readable by the agent when you start a local worker for a self-hosted Claude Managed Agents server, because its shell is unrestricted and runs as you. The `.env` file on the quickstart stack's machine, with its keys, is within that reach. A disposable machine is therefore the better place to experiment. More generally, workers should live in a VM or container with nothing worth protecting, and one credential should stay away from worker machines: the server API key.